**How could attribution be silently broken if the Claude API never complained?**

There are two common ways. A code path that you missed can leave the user profile ID out, and a proxy or gateway can drop the `anthropic-user-profile-id` header in transit. Neither is visible in the reply, because a Claude API response doesn't repeat the ID, so a successful call proves nothing about whether it arrived.

Verify attribution as a separate step. Logging the ID with each request lets you count the end-customer requests that left without one, which catches missed code paths. Those logs record what you sent and not what arrived, though, so a header dropped further along needs another check, such as a usage report grouped by `user_profile_id`.